Before the call even connects, Hana's Windows language-exchange app tries to look up the local participant so it can prepare a self-view. The lookup gives her nothing to work with.

In the Zoom Video SDK for Windows, the local user is reached through the session object, `IZoomVideoSDKSession`, and `sdk->getSessionInfo()` returns `nullptr` until the session is joined. The Zoom plugin guide in Anthropic's knowledge-work-plugins repository says to wait for the `onSessionJoin` callback, then get the session and call `getMyself()`:

```cpp
// WRONG - not in session yet
IZoomVideoSDKSession* session = sdk->getSessionInfo();  // nullptr!
sdk->joinSession(context);

// CORRECT - wait for onSessionJoin callback
void onSessionJoin() {
    IZoomVideoSDKSession* session = sdk->getSessionInfo();  // Valid
    IZoomVideoSDKUser* myself = session->getMyself();       // Valid
}
```

Hana moves her lookup into `onSessionJoin`, where both pointers are valid.